**Which `marketplace.json` field stops my Claude Code users from installing plugins from other marketplaces?**

None does. The `marketplace.json` catalog that you publish describes your own marketplace, and it has no field that limits what else a user can install in Claude Code.

What you're after is the marketplace allowlist, and that is a managed setting called `strictKnownMarketplaces`. It is set in managed settings, which an organization's admin controls, so editing your catalog won't produce the restriction. If you own the marketplace but don't administer the organization's Claude Code settings, take the request to the admin who does.